**Get, Update and Delete Workspace Member (Claude API, beta)**

Get Workspace Member, Update Workspace Member and Delete Workspace Member are beta organization endpoints of the Claude API that act on a single member of a workspace. All three use a path holding `{workspace_id}` and `{user_id}`. Get uses `GET` to retrieve the member, Update uses `POST` to update the member, and Delete uses `DELETE` to delete the member.

```
GET    /v1/organizations/workspaces/{workspace_id}/members/{user_id}
POST   /v1/organizations/workspaces/{workspace_id}/members/{user_id}
DELETE /v1/organizations/workspaces/{workspace_id}/members/{user_id}
```